**My agent works solo and just checks in with an advisor model. What's the right way to keep it from delegating once it's on the new type?**

Switch off `subagents` as a whole when you move the Claude Managed Agents (beta) agent to `multiagent_20261001`:

```json
{
  "multiagent": {
    "type": "multiagent_20261001",
    "subagents": { "type": "disabled" },
    "workflows": { "type": "disabled" },
    "advisor": { "type": "enabled", "model": "claude-opus-5-6" }
  }
}
```

Disabling `workflows` here also stops workflow runs, which would otherwise be enabled by default. Avoid the tempting alternative of disabling only `subagents.inline_agents`, the setting that lets the agent define subagents itself: with no agents listed, that request is rejected with a 400 error. Neither this type nor advisor models are available on Amazon Bedrock.